**How do I wrap an existing function for the tool runner?**

*I've got a `getWeather(city)` function. I tried reusing my JSON `input_schema` with the Zod helper in the Claude TypeScript SDK. What should the definition look like?*

For the tool runner, the beta feature that manages the tool call loop for you, pass `betaZodTool()` four fields: `name`, `description`, `inputSchema` and `run`. The key is camelCase `inputSchema`, and its value is a Zod schema rather than handwritten JSON. Zod is a TypeScript data validation library, and the helper needs version 3.25.0 or later.

```typescript
import { betaZodTool } from "@anthropic-ai/sdk/helpers/beta/zod";
import { z } from "zod";

const getWeather = (city) => `${city} today: 34F, snow flurries`;

const weatherTool = betaZodTool({
  name: "get_weather",
  description: "Get today's current weather for a city.",
  inputSchema: z.object({
    city: z.string().describe("The city to check"),
  }),
  run: async ({ city }) => getWeather(city),
});
```

The `run` function is where your own code executes.